Retrying the original `tools/call` is the wrong way to answer a question that an MCP (Model Context Protocol) server raises while a task is running. According to SEP-2663, the Tasks Extension proposal created 2026-04-27 (Final; later protocol changes are not reflected), the question reaches the client through `tasks/get` and the answer goes back through `tasks/update`. The payload looks much like a SEP-2322 multi round-trip request, but the two are separate mechanisms, and the one tied to tasks is called `inputRequests`.